**Q: On Windows. What do I install before starting the MCP tunnels quickstart for Claude Platform?**

Three prerequisites apply on every operating system:

- Docker and Docker Compose, on a machine that can reach the internet outbound.
- A Claude Console role with permission to manage MCP tunnels.
- OpenSSL at version 1.1.1 or newer, used to generate the certificates.

OpenSSL is the item that differs for you. It ships with macOS and with most Linux distributions, whereas Windows users install it themselves and must make sure the `openssl` binary can be found on `PATH`. MCP tunnels, which let Claude call a private MCP server, are in research preview, so request access at https://claude.com/form/mcp-tunnels as well.